**I added NODE_EXTRA_CA_CERTS for our proxy's certificate. How do I test it in the Claude Code VS Code extension, and what if the error comes back?**

Begin by running **Developer: Reload Window** from the Command Palette. Next, try the feature that was failing: start a dictation recording or open the **Cloud** tab, and click **Reconnect** should that button appear. A returning error means a trip to the log, so run **Claude Code: Show Logs** and search it for `NODE_EXTRA_CA_CERTS`. Whenever Claude Code is unable to use the certificate file, the matching line states why. Remember that this procedure needs extension version 2.1.307 or later, with the variable set in the `env` block of `~/.claude/settings.json`.